**Can't select a new operator service account**

*Archived both the operator service account and the default workspace of our Linked billing app. Console won't let me pick a replacement account. What now?*

Contact [Anthropic support](https://support.claude.com/en/articles/9015913-how-to-get-support). In Claude Platform's Linked billing beta, an app with an archived operator service account (the account that bills linked customers) normally recovers by getting a new one on its **Client authentication** tab. When the app's default workspace, where requests with customers' own access tokens run, is archived too, the Claude Console can't select a new service account.

The Console may be showing a **Delete app** button because the account is gone, but you don't need to delete the app. Nothing bills as the app until it has a new operator.